A videographer hired by a software vendor plans to shoot footage at Anthropic's conference for the vendor's advertising, and she also wants a few snapshots for herself. The Code with Claude Code of Conduct separates the two. Attendees may take photographs for personal, non-commercial use only, while photography or recording for commercial purposes requires prior written consent from Anthropic, so the advertising shoot needs that consent first. Certain sessions will be clearly marked as confidential or no-recording, and she must comply with those designations. Harassing photography or recording of an attendee without consent is strictly prohibited. She may end up on camera too: by attending, attendees consent to being photographed, filmed or recorded by Anthropic or its designated representatives for marketing, promotional and educational purposes, as set out in the Conference Terms & Conditions.